**Comment and cycle tools in the Linear connector for Claude**

The Linear connector for Claude has two tools for comments and one for cycles. Its Claude marketplace listing gives the comment tools as `list_comments` and `create_comment`, and the cycle tool as `list_cycles`. Planning cycles is among the activities that the listing says the connector supports in Linear, alongside tracking progress and coordinating development tasks.